An infrastructure administrator, Dalia, hosts a Model Context Protocol (MCP) server over HTTP in an environment where connections that stay open for a long time keep dropping. Clients miss word of changed tool lists and go on using old ones.

This trouble is one of the motivations of MCP proposal SEP-2549 (created 2026-04-09). On HTTP-based transports, notifications need long-lived SSE streams, and many clients and servers struggle to support them. The proposal's goal is to make SSE streams an optional optimization, with the protocol functioning without them.

Its tool is a time-to-live (TTL). Dalia's server returns `ttlMs`, a freshness period in milliseconds, on results such as `tools/list`, and clients re-fetch once that period has passed without waiting for a push. The TTL is meant as a freshness hint checked when the list is needed. For binding rules, she should consult the current MCP specification.